**I ran one prompt across several models for our commerce agent. The best scorer wins on quality and the smallest is bound to win on speed, correct?**

Neither conclusion is safe, according to Anthropic's September 2, 2026 commerce agents guide, whose authors say both points regularly surprise teams. A prompt is tuned to one model. In their experience a smaller model usually needs instructions the current model infers, and a larger one follows to the letter instructions the smaller one ignored. Give each candidate a few rounds of iteration on its failing cases before ruling it out. On speed, they report that a more intelligent configuration sometimes wins on latency, most commonly at p90 and p99, because it plans tool calls better and needs fewer rounds on the most complex requests.